Two engineers at a language-tutoring startup disagree during review. Their lesson-grading agent calls the Claude API from sandbox code, and the company's own key was moved into the platform's credential store last quarter. One of them argues that this storage settles the matter.

That store is a vault in Claude Managed Agents (beta), and it gives no exemption. When Claude keys are cleaned out of a `limited` cloud sandbox, a key from the session's organization (the one that runs the session) or from a trusted organization should be removed even if it is in a vault. The calls that use it move out of the sandbox as well.

One caution applies to vault work: sandbox code should not archive or delete a vault or vault credential to replace it. If that call succeeds, the old credential can't be used again, even if saving its replacement fails.